Bito's Claude-powered AI tooling made pull request cycles 89% faster and came with 34% fewer regressions, according to Bito CEO Amar Goel. He put the speedup another way as "1/10th the time from open to merge." Goel based these figures on feedback from companies like PubMatic, Gainsight and Privado.